**Why Fountain chose Claude**

Fountain, a frontline workforce management platform, evaluated multiple AI models and selected Claude as the foundation of its AI-native strategy. Anthropic's case study says the team was particularly impressed by Claude's reliable reasoning and low hallucination rates, its naturally helpful tone, and its high context capacity for processing long hiring histories. Will Jensen, Fountain's Senior Director of Strategic Projects, said: "Claude models stood out to us because they align with how we think about trustworthy AI in frontline work."